Agent Proxy, which carries the HTTP and HTTPS requests from a Claude Tag channel's sandbox, picks up a newly saved domain entry (an allowed hostname) within about a minute. That holds for existing Slack threads as well as new ones, so you can wait briefly and retry in the same thread. Attaching a bundle works differently: a bundle added to a channel after a thread started isn't guaranteed to reach that thread, so start a fresh thread to use its entries.